A technical writer named Owen checked out a documentation repository whose README promises ready-made helpers for Claude Code, such as a style review and a changelog drafter. None of them are available in his session, and he began to suspect that the checkout was incomplete. Claude Code had already told him the reason:

```
Skills, commands and agents from ... were not loaded: that repository isn't trusted yet
```

This is workspace trust at work. Claude Code holds back three kinds of repository content until the repository is trusted: skills, commands and agents. Downloading the files again doesn't address that, because the stated cause is the repository's trust status. Owen's next step is to trust the repository that the message refers to, since Claude Code won't load those helpers from one that is still untrusted.